Keeping reviewers away from retained data in an Enterprise Frontier Safeguards (EFS) Amazon S3 bucket for Claude depends on S3 grants, because a single KMS key protects all of the bucket's contents. Give readers no S3 permission outside `transcripts/` and the review folders. Inside them, grant `s3:GetObject` and prefix-limited `s3:ListBucket`, together with `kms:Decrypt` on the key. A reviewer who answers cases must store the response under `review-responses/` with default encryption, or Anthropic can't read it if another KMS key was used. That upload calls for `s3:PutObject` on `review-responses/*` and `kms:GenerateDataKey` as well.